A logistics company keeps its Slack setup for a dispatch team in Terraform. An organization owner has placed the dispatch channel on a restricted runner pool, and the developer wants to know what value the configuration should carry.

In the Claude Tag API (beta, Claude Enterprise organizations only), Anthropic's Terraform provider manages a channel with `anthropic_beta_claude_tag_slack_channel` and a Slack workspace with `anthropic_beta_claude_tag_slack_workspace`. When either one stores a restricted runner pool, the resource must set `environment_id` to that pool's ID, which starts with `ccpool_`.

The ID can be looked up rather than guessed. Read the data source of the same name for that channel or workspace, and take the value from `settings.environment_id`. Put it in the resource's `settings`. Omitting it is no option, because Terraform clears an `environment_id` that is left out, and an apply that would clear a restricted pool's ID fails.